A paralegal has one afternoon to cite-check a dismissal memo and needs to know which authorities deserve attention first. Memos from the termination-review skill, in the employment-legal plugin of Anthropic's claude-for-legal repository, answer this through tags, because the skill tells Claude to mark every citation with where it came from. Citations retrieved from a legal research connector carry `[Westlaw]`, `[CourtListener]` or the MCP tool name. Web-search citations carry `[web search — verify]`. Citations recalled from training data carry `[model knowledge — verify]`, and those the user supplied carry `[user provided]`. The paralegal should start with anything tagged `verify`, since the skill says those citations carry higher fabrication risk and should be checked first. One instruction keeps that ordering usable: "Never strip or collapse the tags."